**From a key in `.env` to a working embeddings client**

With `VOYAGE_API_KEY` saved in a project's `.env` file, Python code loads that file first and builds the embeddings client afterward. Calling `load_dotenv()`, imported from `dotenv`, does the loading.

```python
from dotenv import load_dotenv
import voyageai

load_dotenv()
client = voyageai.Client()
```

The last line, which passes no arguments, produces the VoyageAI client through `voyageai.Client()`. VoyageAI is the embedding provider recommended in Claude Academy's "Building with the Claude API" course.